**Reading paid-ad performance in Claude for Small Business**

Paid-ad results reach the Claude for Small Business plugin by two routes. One is native and uses the TikTok Ads connector. The other serves the remaining ad platforms and runs over a Zapier connection set up by the plugin's `build-connector` skill. The skill that reads ad performance through both routes, presented as an ads consultant that turns into an ads agent, is `ad-manager`.